By default, the request hook of Claude Code's self-hosted Agent Proxy sees no more than 64 MiB of any request's body. If the hook has to see each body in full, whatever its size, the value to use is `0`. For a different cap, give the size as a whole number of bytes. The proxy reads this value at startup from the environment variable `SELF_HOSTED_AGENT_PROXY_HOOK_MAX_BODY_BYTES`.

```bash
# Show every body whole
export SELF_HOSTED_AGENT_PROXY_HOOK_MAX_BODY_BYTES=0
```